# Reading a block log from a Claude tool loop

A developer logged the content blocks of a Python agent on the Messages API that runs `claude-opus-5-5`. The second response, which followed a `read_file` result for `auth.py`, produced two entries: a `thinking` block with no text, then a `tool_use` block for `session.py`.

The position of the empty block is informative. A progress update sits right before the tool call that it introduces, in its own thinking block. It tells the person watching what Claude found and what it will do next, and it isn't reasoning. With default settings the block has no text, so a screen fed by text blocks alone shows nothing. Setting `thinking.display` to `"updates"` and sending the `thinking-display-updates-2026-08-18` beta fills it in.

After that change, the logger needs one branch per block type:

```python
for block in response.content:
    match block.type:
        case "thinking" if block.thinking:
            print(f"[status] {block.thinking}")
        case "tool_use":
            print(f"[call] {block.name}")
        case "text":
            print(f"[text] {block.text}")
```

The condition on the first case passes over thinking blocks that remain empty.

The outgoing side of the log deserves the same reading. The request that returned the `auth.py` result should show three entries in `messages`:

1. A `user` turn with the question.
2. An `assistant` turn with Claude's first response in full: the `tool_use` block together with any thinking blocks.
3. A `user` turn with a `tool_result` block whose `tool_use_id` equals the `id` of that `tool_use` block.

If the first response contained thinking blocks and entry 2 shows none, the code is trimming the response and should send it back whole.